Release 0.16.x of self-hosted Claude Managed Agents, and every earlier release, comes with two cautions as a rollback target. First, if you redeploy it on the migrated database, sessions that the newer release served can fail or end after the rollback, and they can lose their `/workspace` files. Second, if your sandboxes run on Google Kubernetes Engine (GKE), go back to it only while the cluster is still on GKE 1.35. The GKE condition holds for both a redeploy and a restore from backup.